An "empathy opportunity" is the label given to a contact who is experiencing friction, and the signal behind it is a newly opened support ticket. The ticket is classed as an activity signal, alongside emails, meetings, community posts and product logins. This reading is set out in the Contact Signals guide, which belongs to the contact-research skill of the partner-built Common Room plugin that connects Claude to Common Room's MCP server.